The owner of a self-hosted blogging product wants less code exposed to attackers, but she fears that hardening will break things for people who install it and never touch a setting. The Claude Security plugin for Claude Code treats that concern as a fixed rule.

In Stage 1 (Default Attack Surface Reduction) of its attack-surface-analysis skill, the fixes are reachability gates, changes that put code which is reachable by default but unused by default functionality out of an attacker's reach. The hard requirement for them is that "a fresh default install behaves identically with every gate applied." The stated aim is to maintain the developer's original intent while reducing what is reachable. For the product owner, this means the gates are designed so that someone who installs her software fresh with default settings sees the same behavior as before.